**Troubleshooting: mismatched expectations with Claude Managed Agents**

The entries below cover Claude Managed Agents, Anthropic's beta harness for running Claude as an autonomous agent.

**"The agent is heading the wrong way in the middle of a task."** There is no need to wait for it to finish. A running session accepts further user events, the messages your application sends to the agent, and these guide it as it works. You can also interrupt the agent to redirect it.

**"Sessions behave differently after we moved off the Claude API."** Managed Agents is also offered in beta on Amazon Bedrock, on Claude Platform on AWS and on Claude Models on Google Cloud (Anthropic managed). Certain features and aspects of session behavior on those three are not the same as on the Claude API, so compare against the platform-specific differences first.

**"We are unsure whether our model is supported."** Match your identifier against the supported set: `claude-fable-5-2`, `claude-mythos-5-2`, `claude-fable-5-1`, `claude-mythos-5-1`, `claude-fable-5`, `claude-mythos-5`, `claude-mythos-preview`, `claude-opus-5-6`, `claude-opus-5-5`, `claude-opus-5`, `claude-sonnet-5-6`, `claude-sonnet-5-5`, `claude-sonnet-5`, `claude-haiku-5-5`, `claude-haiku-4-5-20251001`, `claude-opus-4-8`, `claude-opus-4-7`, `claude-opus-4-6`, `claude-sonnet-4-6` and `claude-opus-4-5-20251101`.

**"We set up self-hosted sandboxes and expected the full service to be local."** These are two separate options. Self-hosted execution places the sandboxes on infrastructure you control. Running all of the Managed Agents service yourself is a different offering, called self-hosted Claude Managed Agents.